# Choosing a permission mode when Claude Code's Bash sandbox is on

Bash sandboxing limits the writes and network hosts of Claude's shell commands, but two requests still go to your permission mode. One is a command trying to connect to a host (a website or server named by its domain) that you haven't allowed. The other is Claude asking to run a command unsandboxed, such as after a failure. This holds in both sandbox modes and even with an empty list of allowed domains.

**You want to answer each request yourself.** Use Manual or `acceptEdits`. Both ask you about the new host and about an unsandboxed command that needs approval.

**You want both requests refused.** Use `dontAsk`. The host is blocked and the unsandboxed command is denied.

**You want a classifier to review requests.** Use `auto`. Claude can name the host in the command's `allowed_domains` parameter, and the classifier reviews it with the command. Hosts Claude didn't name can be blocked. The classifier also decides on unsandboxed commands, apart from actions no mode auto-approves.

**You accept going without these prompts.** In `bypassPermissions`, the command can connect with no network prompt. An unsandboxed command can run with no permission prompt, apart from actions no mode auto-approves.

**You are in `plan` mode.** The command can connect to the new host if `bypassPermissions` mode is available. Otherwise, you're asked. Unsandboxed commands follow plan mode's own handling of commands.

Some hosts never reach this decision. A denied domain, the `strictAllowlist` setting, or the managed `allowManagedDomainsOnly` setting can refuse a host before your permission mode sees it.